If a tool call in a Managed Agents session stops to wait for approval, the application's event-streaming loop is the place to respond. In C#, the reply is a `BetaManagedAgentsUserToolConfirmationEventParams` event that carries the `ToolUseID` and a `Result` of `"allow"` or `"deny"`. Such pauses can happen despite what the policy's name might suggest: they are part of the `auto` permission policy, written as `BetaManagedAgentsAutoPolicy` in the Anthropic SDK's beta types.